**Could somebody lay out the whole life of a code execution container? I keep seeing different durations.**

Two clocks govern the sandbox container behind Claude's code execution tool.

The first measures idleness. After roughly 5 minutes without activity, the container is checkpointed. That is recoverable: a request that carries the container's ID restores it, as long as the container hasn't expired.

The second measures age. The container expires 30 days after it was created, and from then on it can't be reused. You get a new one by sending the request without the `container` parameter.

The third duration you've probably noticed is `expires_at`, in the response's `container` object. It is a shorter, rolling timestamp, and it doesn't tell you when the 30-day limit arrives.